`Tab Context` names the footer that the Claude API writes, after a blank line, at the end of a browser use tool (`browser_toolset_20260801`) result containing both text and a `browser_state` block. Applications send the structured block and never append this text themselves.

```text
Tab Context:
- Executed on tab_id: tab-1
- Available tabs:
  • tab_id tab-1: "Documentation" (https://example.com/docs)
  • tab_id tab-2: "Pricing" (https://example.com/pricing)
```

`Executed on` shows the call's `tab_id` input, or the active tab when the call had none. The tab lines have no `(current)` marker.